**Technically speaking, what lets a Claude Agent Skill contain runnable code when a prompt can't do the same job?**

The environment makes the difference. With Agent Skills, Claude operates in a virtual machine (VM) that has filesystem access, so a Skill can exist there as a directory. That directory holds three kinds of material: instructions, executable code and reference materials. Using the VM this way gives Skills capabilities beyond what prompts alone make possible.

For the layout, think of the onboarding guide you would prepare for a new team member. A Skill directory is organized along the same lines, keeping guidance, code and reference material together for whoever has to do the work.